Check the kind of key before wiring up authentication for the Claude API in TypeScript. An organization-scoped key, whether it is a personal key or belongs to a service account, has an extra requirement: requests must state a workspace ID. Applications built on the Anthropic TypeScript SDK supply that ID through a request header named `anthropic-workspace-id`.